**Choosing the prompt cache TTL yourself**

The prompt cache TTL, or time to live, is how long cached prompt content lasts. Claude Code on Claude Platform on AWS, the Anthropic-operated Claude API with AWS authentication, lets you choose this TTL yourself. Doing so makes it possible to give the main conversation one TTL and give a different one to the requests that Claude Code makes outside that conversation. Caching itself is automatic with a 5-minute default, and the API bills 1-hour cache writes at a higher rate.